Limiting the damage an attacker can cause, rather than concentrating on keeping intruders out, is the goal of one of the three Zero Trust principles. Organizations pursue it by segmenting by identity, putting fine-grained access controls in place, and making sure that a compromised system gives no access to other systems. The design starts from the expectation that compromise will happen, and Anthropic's guide on Zero Trust for AI agents calls the principle "assume breach."